Your application starts receiving `400` responses when it creates sessions, sends messages or confirms tool calls on a self-hosted Claude Managed Agents server, yet its tool results go through. That pattern matches a paused agent. The server keeps taking tool results throughout a pause, except when a request pairs them with an interrupt. To confirm the cause in code, inspect `error.details.error_code` in the error body and compare it with `agent_paused`.